**I thought a late result had to be the final answer for an async tool call. How would I tell Claude about a test failure at the halfway point?**

A late result, one that you send after the call's first result, doesn't have to be final on the Claude API. It can be another running result, which delivers output while the work continues:

```json
{
  "type": "tool_result",
  "tool_use_id": "toolu_01",
  "content": "Job 12: 120 of 228 tests done so far. FAILED test_login",
  "status": "running"
}
```

That block is a progress update, and it has a price: every update takes a request and a response from Claude. Collect the output that arrives between requests and send it as a single block, not one update per test.